**Recognizing uploaded files by their attachment IDs**

Suppose an attachment list from the Claude Enterprise Compliance API shows `dashboard_mockup_v1.pdf` with the ID `claude_file_01UaT9wBcDfGhJkLmNpQrSv7`. That entry is a file someone uploaded to a claude.ai project, the same category that covers images and spreadsheets. An upload in a project from the new projects experience (one ongoing conversation that Claude coordinates) would have an ID starting with `claude_proj_file_`. Either way, the content comes from Download file content, and the entry's `type` is `project_file`.